**Two layers of roles on Claude Platform, and where neither applies**

A person on Claude Platform can hold two kinds of role. The organization role (such as admin, developer, user or billing) applies across the organization. A workspace role applies inside one workspace, which is a division of the organization for a project, environment or team. Knowing which layer governs an action tells you whose permission to check.

*The workspace layer.* Three workspace roles can create API keys: Workspace Limited Developer, Workspace Developer and Workspace Admin. Each can make two types of key in its own workspace, personal keys and legacy workspace keys. The Claude Code workspace, which Anthropic creates automatically for Claude Code sign-ins, doesn't follow this rule.

*The organization layer.* Three other kinds of key depend on the organization role: service account keys, keys for the default workspace, and keys scoped to the whole organization. A developer who can create a personal key in the Payments workspace but wants an organization-scoped key should look at their organization role, since that is what decides the request. Workspace creation also sits at this layer and is reserved for organization admins. Organization users and developers get into a workspace only when an admin adds them.

*Cloud platforms.* On Claude Platform on AWS and on Claude Models on Google Cloud (Anthropic managed), the question of who may call the API in a workspace is answered by the cloud provider's identity and access management (IAM). Nobody assigns workspace members or workspace roles there, and the Claude Console is no exception.